Comprehensive due diligence and multi-asset portfolio optimization are the kinds of complex financial problems that Anthropic says specialized AI agents can solve by collaborating. Its financial services guide to building autonomous AI agents describes a pattern that makes these sophisticated, collaborative workflows possible and positions it as the way to scale up. The pattern is called multi-agent orchestration.